Sessions in Claude Managed Agents pay 1.1x the standard rate for model requests when their agent is pinned to US-only inference. The multiplier matches the data residency price of US-only Messages API requests on Claude 4.6 and later models. The pin is part of the agent's model configuration, where the `inference_geo` field is set to `"us"`.